**My key is brand new, so why is "this organization" not enabled?**

*I'm new to this. I made a key an hour ago and my first request came back with:*

```text
Compliance API is not enabled for this organization
```

Nothing is wrong with the key. The Claude Compliance API sends this message, as a 400 with type `invalid_request_error`, when the key is valid but the Compliance API itself is not enabled for the organization or parent organization that the key belongs to. Having a key and having the API enabled are separate things. Get the Compliance API enabled through its setup process, then send the same request again. An unrecognized, deactivated or expired key would produce a 401 instead.